Dynamic filtering, in which Claude writes and runs code to filter search results before they reach the context window, depends on both the tool version and the model. On the Claude API, the supporting tool versions are `web_search_20260209`, `web_fetch_20260209` and those that come after them. The supporting models are Claude 4.6 and later, a group that includes Fable and Mythos.